**Q: I wrote a wrapper script that runs `export ANTHROPIC_API_KEY=""` before calling the `ant` CLI, to force it onto my browser login. Why does it still ignore the login?**

An empty variable is still a set variable. `ant`, the CLI for the Claude API, checks credentials in a fixed order, and `ANTHROPIC_API_KEY=""` keeps its place in that order, so the request authenticates with an empty key. The profile saved by `ant auth login` is never reached.

The variable has to be unset, not blanked. Your wrapper can remove it for just the `ant` call, and should remove `ANTHROPIC_AUTH_TOKEN` too, because a stale token overrides profiles the same way:

```sh
env -u ANTHROPIC_API_KEY -u ANTHROPIC_AUTH_TOKEN ant models list
```

Run `ant auth status` with the same `env -u` prefix to confirm that the profile won.